Administering a sub account's Zoom Rooms can involve adding a room, deleting one, listing them all, or reading and changing room and account settings. It can also mean using room controls, changing the Zoom Rooms app version, configuring controller apps or fetching the virtual controller URL. Zoom's classic OAuth scope for this work on sub accounts is `room:master`, as documented by the oauth skill of the Zoom plugin for Claude in anthropics/knowledge-work-plugins.